An administrator reviewing Claude Compliance API credentials has two places to look. Keys with no selectable scopes, the Console Admin API keys, are shown and deleted at `platform.claude.com/keys/admin-keys`, the Admin keys page of the Claude Console. Keys whose scopes were chosen at creation, the Compliance Access Keys, live in claude.ai. Open **Organization settings**, choose **API** to reach the API settings page, and find the **Keys** section, which supports deletion and shows each key's permissions under **Scopes**.